**Q: I exported my private key from Okta and pasted it into Claude Tag's connector form. No complaints from the form, but then saving failed. What happened?**

You most likely pasted a JWK. Identity providers such as Okta export the key as a JWK, which is a JSON object, by default. The **Private key (PEM)** field of the **OAuth 2.0 JWT bearer** credential type needs a PEM-encoded RSA private key without a passphrase, so convert the JWK to PEM first and paste that.

The silence from the form meant nothing, because Claude Tag's custom connector form doesn't check the key's format. A wrong format surfaces only when you save. An unconverted JWK, a PEM key that isn't RSA, and a passphrase-protected key all fail at that point.